Protecting the default branch and release branches with branch rules leaves one path to your GitHub Actions secrets open. A workflow file pushed to a new branch falls outside those rules, and GitHub Actions can run it on that branch with the secrets. A session of Claude's PR Steward can make such a push when your installation of the Claude GitHub App grants write on workflows. Look at that permission before adding a bot like `dependabot[bot]` to PR Steward's list.